# Questions and Answers on the VS Code Updates in Claude Code 2.1.334

**What happened to the "New Conversation" command?**
Claude Code 2.1.334 renamed it "New Session". The change was part of a wider one: menus, dialogs and notices in the panel now use "session" where they had said "conversation" or "chat".

**An MCP server failed to connect. Which action comes first?**
For a Model Context Protocol server in that state, the MCP servers dialog now lists Reconnect ahead of Authenticate.

**Why did my usage reset times change format?**
They now follow the display language of VS Code, provided that the time format setting is still at its default.

**Do long conversations load faster for everyone?**
Anthropic's changelog describes the improvement under three conditions together. The window is remote (SSH, WSL or a container), the plan is Pro or Max, and no mods are installed. In that case long conversations finish loading sooner.

**What looks different in the new look?**
"New look" is the changelog's name for an appearance of the panel, and these display improvements are specific to it. Tool rows render JSON lists of records as tables. The answer to `/code-review` gives each finding a separate row with a file link. In lists, older models fold under "More models".

**How do I watch or halt background work in the new look?**
Use the Show output link. It opens the live output along with Stop.